**Worked Example: Researching a Stay with Airbnb Search & Listings**

Suppose four friends want a place to stay for a weekend and have a budget in mind. One of them uses Claude with Airbnb Search & Listings, a Desktop Extension that supplies two tools:

- `airbnb_search`
- `airbnb_listing_details`

**Step 1: Turn the trip into filters.** Each thing the group has decided corresponds to a filter that the extension's claude.com marketplace listing names.

| What the group knows | Filter |
|---|---|
| The town they want to visit | Location |
| The weekend they are free | Dates |
| Four travelers | Guest count |
| The least and most they will pay | Price range |

Further filters are available beyond these four, since the listing ends its enumeration with "and more."

**Step 2: Search.** Going by its name, `airbnb_search` is the tool that fits this stage, where the aim is to find Airbnb listings matching the group's criteria.

**Step 3: Look closely at a candidate.** Once a property seems promising, the questions change from "what is available?" to "what is this place like?" The name of the second tool, `airbnb_listing_details`, matches that need. The extension can get detailed information about specific properties, and the listing names four kinds: amenities, policies, location details and highlights. The friends could check the amenities for what the place offers, read the policies that apply to it, and use the location details and highlights to compare it with another candidate.